Managed Agents accepts Agent Skills, the packages of instructions and resources that specialize Claude, by two routes. The first is on the agent: skills are attached in the agent's `skills` array. The second is on the session: skills are loaded from a GitHub repository that is mounted there. This differs from the Messages API, where Skills are listed in `container.skills` alongside the code execution tool.